"Provide the summary in bullet points nested within the XML header for each section" is the formatting instruction in Anthropic's example prompt for summarizing sublease agreements with Claude Opus 5.6 from Python. It gives every summary a consistent structure. The prompt follows the instruction with a sample block:

```text
<parties involved>
- Sublessor: [Name]
// Add more details as needed
</parties involved>
```

Since each part of the summary comes back inside its own tags, code can parse the parts out as a post-processing step.